**Protecting later sessions from poisoned memory**

Prompt injection in one Claude Managed Agents session can contaminate later ones if the agent handles untrusted input while holding write access to persistent memory. The risky combination is untrusted content plus a memory store attached with `read_write`. For reference material, the recommended setting is `read_only`. A developer can also archive a store, an irreversible step after which the store is read-only, or delete it. Retrieving, updating and listing are the remaining ways to manage memory stores.